Output-token prompting, which means prompting Claude to produce fewer output tokens, moves up the priority list in latency-bound products, those where response time is the constraint. Output tokens influence latency in addition to cost. With streaming the link is immediate, because streamed tokens are directly perceived latency. In such products the same prompt edit can address both speed and spending.